**Streamed in, then sent back**

Consider an application that streams a response from the Claude API with thinking in use and later returns part of that response to the API. One kind of content supports both directions: it can arrive as part of a stream, and it can go back to the API as long as the documented rules for returning it are followed. This content also comes with summaries and signatures. On Claude Platform it is known as the thinking block.